All reasoning and all judging in a siege run happen in subagents that are launched fresh. Each judging step gets its own `math-proof-judge`, and each query (a question for a worker) gets its own `math-proof-worker` or `math-proof-worker-deep`, the choice between them being set by the round number. That leaves the Claude session with no mathematics to do or assess. The siege skill of the math-proof plugin calls this coordinating role the orchestrator.